**Q: Just added resources to `mcp_server.py`. How can I try them out?**

Use the MCP Inspector, a testing interface for Model Context Protocol (MCP) servers that you open in a browser. Start your server with this command:

```bash
uv run mcp dev mcp_server.py
```

Once it is running, connect to the inspector in your browser. There you will see the resources your server defines, meaning the data it exposes to clients at URIs such as `docs://documents`. Click one to test it, and the inspector shows the exact response structure that your client will receive.